**Authorizing a returning Zoom user without leaving Zoom**

A developer who wants users to grant access while staying inside the Zoom client can find a worked pattern in Anthropic's `knowledge-work-plugins` GitHub repository. It sits in the partner-built Zoom plugin, a Claude plugin for planning, building and debugging Zoom integrations, under the `zoom-apps-sdk` skill. According to that example, this approach gives returning users the best experience. The pattern is called In-Client OAuth with PKCE, and its file is `partner-built/zoom-plugin/skills/zoom-apps-sdk/examples/in-client-oauth.md`.